Two files, `apps/api.py` and `apps/worker.py`, need the newest Opus model while the rest of the repository stays as it is. In Claude Code, the prompt `/claude-api migrate apps/api.py and apps/worker.py to the latest Claude Opus model` does that job. For one directory the wording becomes `/claude-api migrate everything under src/ to the latest Claude Opus model`, and for the full codebase it is `/claude-api migrate this project to the latest Claude Opus model`. All three prompts run `migrate`, the model migration subcommand of the `claude-api` Agent Skill.